**Reproducing a demo shown at a model launch**

To rerun a demo from a model launch, a reader needs the precise prompt that was used and the setup around it. The Anthropic DevRel team shares both for the demos collected in its GitHub repository anthropics/claude-code-playground, under the directory `launch-demos/`. A reproduction may not always succeed: the team warns that examples in this unofficial playground may break as Claude Code, the Claude API and the models change.